Grace manages a museum's collection database through an MCP server. She would like client applications to run lookups without asking and to pause for confirmation before a record is removed. Tool annotations carry that information. They are hints for clients, which may use them to auto-approve read-only tools or confirm destructive ones, and they never change how the MCP TypeScript SDK runs the tool.

The mcp-builder skill's Node/TypeScript v2 guide describes four. `readOnlyHint` is set to `true` when the tool does not modify anything. `destructiveHint` is `true` when it may delete or overwrite data. `idempotentHint` applies when the call can be repeated with the same arguments with no extra effect. `openWorldHint` marks a tool that talks to an external system, as most API tools do.

Grace's lookup tool is registered with:

```typescript
annotations: { readOnlyHint: true }
```

Her removal tool sets `destructiveHint` to `true`.